An agent ID is the only identifier needed to retrieve the full version history of a Claude Managed Agents agent from Go. The request carries no other settings, so its params struct stays empty, and the result arrives as an iterator that handles paging while the program loops over it. In the beta namespace of the Anthropic Go SDK, the history hangs off the agents resource under `Versions`, and the method to call is `client.Beta.Agents.Versions.ListAutoPaging`.

```go
iter := client.Beta.Agents.Versions.ListAutoPaging(ctx, agent.ID, anthropic.BetaAgentVersionListParams{})
for iter.Next() {
    fmt.Println(iter.Current().Version)
}
if err := iter.Err(); err != nil {
    panic(err)
}
```